**Which secrets do I need to plan for when deploying Claude apps gateway with the AWS example, and where do they go?**

Plan for three, all held in AWS Secrets Manager, which the gateway reads them from:

- the JWT signing key
- the OIDC client secret, used with your OpenID Connect identity provider (Okta in the example)
- the Postgres URL, which points to the Amazon RDS for PostgreSQL instance serving as the gateway's store

A Bedrock credential is not on that list. In the AWS example deployment, Claude apps gateway reaches Amazon Bedrock through its IAM role, so Secrets Manager holds just the signing key, the client secret, and the database URL.